The 5.x Claude models supported by Enterprise Frontier Safeguards (EFS) for customer traffic number ten on the Claude API and on Claude Models on Google Cloud (Anthropic managed). They are Claude Fable 5.2, 5.1 and 5, Claude Opus 5.6, 5.5 and 5, Claude Sonnet 5.6, 5.5 and 5, and Claude Haiku 5.5. EFS, which holds safety data in a bucket belonging to the company or its customer, is in beta for these models on the Messages API.